**Troubleshooting financial analysis in Claude: three failures and their fixes**

*Symptom: the analysis fails outright, or the output is too large to use.*
Count the companies in the prompt. Asking Claude to cover 50 or more companies in one request can produce overwhelming results or cause the whole analysis to fail. Split the list into groups of 5-10 companies, run each group separately, and combine the results afterward.

*Symptom: Claude returns companies that you would never have picked.*
Look for judgment words in your request. Phrases such as "good companies" or "strong performance" carry different meanings for different analysts, so the results may not match the criteria you had in mind. Replace each such phrase with an explicit quantitative threshold, meaning a metric paired with a number that a company either passes or fails.

*Symptom: the analysis derails because a metric or a period is missing.*
Companies do not all report the same metrics, and some historical data may not be available through your integrations. Ask before you build, for example: "What operational metrics does Daloopa have for Spotify?" Confirming availability at the start saves time and lets you reshape the approach around data that Claude can actually reach.

*A habit that supports this check:* write the data source into the prompt by name. Claude's financial integrations hold different material. Daloopa focuses on SEC filings and fundamentals, while Kensho offers S&P Global market data and business relationships. A prompt that says "Using Daloopa" or that names Kensho/S&P Global tells Claude which integration the request is about.